**Q: I'm new to the Claude API and keep seeing "beta headers" mentioned. What are they for?**

A beta header is a value you send with a request to get early access to something. On the Claude API, beta headers open up experimental features and new model capabilities before those become part of the standard API.

Linked billing is one example. It's a beta feature that lets customers pay for the Claude usage in your product through their own Claude organization. Its beta header is `user-profiles-billing-2026-10-01`, and a request needs that header only when it sends the `billing_policy` field.